**Comparison: What Carries Over and What Is Ruled Out in the GNU GPL v3.0**

The GNU General Public License v3.0, reproduced for FFmpeg 7.0.2 in THIRD_PARTY_NOTICES.md of the anthropics/skills repository, keeps or widens recipients' rights in some events and limits licensees in others.

| Event | What carries over |
|---|---|
| One party's rights are terminated (section 8) | Those who received copies or rights from that party keep their licenses. |
| Propagation results from an entity transaction (section 10) | Each party receiving a copy gets the licenses its predecessor in interest had or could give, and a right to the Corresponding Source if the predecessor has it or can get it with reasonable efforts. |
| A party conveys a covered work and, in a single transaction or arrangement, grants some recipients a patent license for a specific copy (section 11) | The patent license automatically reaches all recipients of the work and of works based on it. |

An "entity transaction" merges organizations, subdivides one, or transfers control of one or substantially all its assets.

| Situation | What is ruled out |
|---|---|
| Rights were terminated and not permanently reinstated (section 8) | The party does not qualify for new section 10 licenses to the same material. |
| A licensee adds a further restriction (section 10) | It may not charge a license fee, royalty or other charge for exercising granted rights, nor initiate litigation, cross-claims and counterclaims included, alleging that making, using, selling, offering for sale or importing the Program or any portion infringes a patent claim. |
| A court order, agreement or other condition contradicts the License (section 12) | Compliance is not excused, and a party unable to satisfy both may not convey the work at all. Agreeing to collect a royalty for further conveying is the License's example. |